Longer cache lifetime costs more at write time in Claude prompt caching. On Claude Opus 5.6, whose base input price is $4 per million tokens, a write kept for 5 minutes costs $5 per million (1.25x) and a write kept for 1 hour costs $8 per million (2x). Under automatic caching in the Messages API, the top-level `cache_control` value picks between them. The 5-minute entry is the default and comes from `{"type": "ephemeral"}`, whereas the 1-hour entry needs the `"ttl": "1h"` setting:

```json
{ "cache_control": { "type": "ephemeral", "ttl": "1h" } }
```